**Q: Vibe AI plugin for Claude: how many tools, and what are they called?**

Ten. The Claude marketplace listing for Vibe AI, a plugin for meetings and calls captured with Vibe Bot, Vibe Dot or the Vibe AI app, names these tools:

- `get_meeting`
- `get_meeting_outline`
- `get_memo`
- `get_summary`
- `list_meetings`
- `list_memos`
- `list_summaries`
- `search_meeting_transcript`
- `search_meetings`
- `search_memos`

By name they fall into three groups: four begin with `get_`, three with `list_` and three with `search_`. Meetings and memos each have a get, a list and a search tool. Summaries appear in `get_summary` and `list_summaries`, outlines in `get_meeting_outline`, and transcripts in `search_meeting_transcript`.